Safety Correspondence is the collective term in Enterprise Frontier Safeguards (EFS, in beta) for three things: Safety Cases, Safety Notices, and your Safety Case Responses. It is one of the data categories that can go into a customer-owned bucket. Your team can read it, and so can Anthropic. Safety Correspondence never contains your prompts or responses.